Before asking Anthropic for more capacity on Claude Platform on AWS, gather five things: the models involved, peak input and output tokens per minute (applied to each chosen model, and not daily totals), your use case and reason, expected monthly spend as a whole number of US dollars, and a single reply address. Estimates can be rough. Subtract tokens read from the cache from the input peak, because most models don't count them toward input-token limits. Mention differing per-model numbers, or a need for a higher tier or spend cap, alongside the reason. All of it goes into the Claude Console's **Request higher limits** form.